**Message Batches API: timing of one example run**

The Message Batches API processes requests asynchronously, so results arrive some time after submission. In the Claude Cookbook tutorial published October 8, 2024, a mixed batch of four requests was created at 00:23:58 UTC and ended at 00:24:27 UTC, about 29 seconds later. Polling it with the Anthropic Python SDK's beta `retrieve` method returned `in_progress` six times before the status became `ended`. This timing describes a single example run and is not a guarantee.

```
Created: 2024-10-08 00:23:58.507550+00:00
Ended: 2024-10-08 00:24:27.768229+00:00
```